One laptop at a publishing house now talks to Claude correctly, and Noah has eighty more to go. His plan so far is a screenshot of the settings and a week of retyping them desk by desk.

Claude Desktop on 3P can export a working configuration instead. The first laptop is connected to Claude Models on Google Cloud (Anthropic managed), the Claude API operated by Anthropic and billed through Google Cloud. On that machine, Noah opens the in-app configuration window again at **Developer > Configure Third-Party Inference…** and clicks **Export**. He then deploys the exported file with MDM, his device management system.

Each device still has to meet the requirements: Claude Desktop 19.9903.0 or later, or 19.28495.1 or later for in-app Google sign-in. The authentication method's own pieces, such as the gcloud CLI, a credentials file or a helper script, also belong on each device.